Consider a task in which each step needs the result of the step before it, or a task small enough for one context window. Anthropic's measurements favored the same setup every time for work like this: one Claude model, the one that would have coordinated, run alone at lower effort. Splitting the job among cheaper workers adds planning, handing off and merging, none of which a lone model pays for. For these two kinds of work, skip the orchestrator pattern.